performance-analyzer is the subagent template for finding performance bottlenecks in the claude-automation-recommender skill, part of Anthropic's claude-code-setup plugin. Subagents are specialized Claude instances that run in parallel. The skill recommends this one for codebases with database queries (ORM usage, raw SQL), high-traffic code (API endpoints, hot paths), user reports of slowness, or complex algorithms (nested loops, recursion). It is meant to find N+1 queries, O(n²) algorithms and memory leaks, using sonnet with Read, Grep, Glob and Bash.